**Q: I assumed every self-hosted Managed Agents setup needs code that copies the per-session secret over to the worker. I run plain `ant beta:worker poll`. Have I missed a step?**

You haven't. In Claude Managed Agents (beta), a worker that both claims work and runs the sessions in a single process hands along the work item's secret, the credential Anthropic issues for the session, with no help from you. Running `ant beta:worker poll` without `--on-work` is one case. The SDK's `EnvironmentWorker` started with `run()` (`Run()` in Go) is another. Forwarding becomes your job only when code of yours sits between the claim and the worker, for example a spawn script called through `--on-work`, or a launcher driven by the SDK poller.